An IT administrator is setting up Claude for a rural clinic and asks what is supposed to happen if a nurse practitioner requests diagnosis codes for a visit while the code lookup tools are switched off.

The `icd10-cm-skill` in Anthropic's Claude for Healthcare plugin (GitHub repository `anthropics/healthcare`) covers that condition. The skill relies on the plugin's bundled ICD-10 Codes connector, whose tools are `search_codes`, `lookup_code` and `validate_code`. If those tools are not available, Claude is instructed to stop, to tell the user that the ICD-10 Codes connector needs to be installed or enabled, and not to produce codes from memory.

The skill explains that codes recalled without verification are exactly where stale-code-set errors come from, and that ICD-10-CM code sets change every October. The administrator's fix is to install or enable the connector.